**Unsupported lockfiles in Claude Code plugins**

`bun.lockb`, `yarn.lock` and `pnpm-lock.yaml` each cause Claude Code to skip a plugin's automatic dependency install. `bun.lockb` is Bun's binary lockfile and can't be checked, so ship a text `bun.lock` or an npm lockfile instead. Replace `yarn.lock` or `pnpm-lock.yaml` with an npm lockfile. Claude Code also skips a lockfile in a format it doesn't read: an npm lockfile needs a `lockfileVersion` of `2` or `3`, which npm 7 or later writes, and a `bun.lock` needs a `lockfileVersion` no higher than `2`.